**Q: Which Zoom classic scope do I request to get a user's ZAK?**

Request `user_zak:read`. In the classic OAuth scopes reference of the Zoom plugin for Claude (anthropics/knowledge-work-plugins), this scope is described as "View user’s zak token", and exactly one API is associated with it: Get the user's ZAK.

The reference lists a similarly named API, Get a user's token, as a separate entry. That one appears under scopes such as `user:read`, `user:write` and `user_profile`. Get the user's ZAK is not in the lists of those three scopes, and Get a user's token is not in the list for `user_zak:read`.